**Q: Our Mac users are standard accounts, so Claude Desktop can't update without an admin password. That means I don't need a setting to hold updates back, correct?**

That's outdated for newer installs. Claude Desktop v7.37095.0 (2026-11-24) changed macOS updates in third-party (3P) deployments to install with no administrator prompt for standard users. This applies where Claude was installed from the PKG installer of v7.37095.0 or of a later release.

On those Macs, the password prompt no longer stands between a standard user and an update. To stop updates, set `disableAutoUpdates`. If your deployment uses a configuration server, that server must send the `disableAutoUpdates` key too.